**Writing a shared wrapper for all our Claude calls. Safe to always include the top-level `cache_control` field regardless of model or platform?**

Not unconditionally. The top-level field enables automatic prompt caching, and some Claude models and platforms don't support that feature. Those reject the field, so check availability for every model and platform that the wrapper targets.

Where automatic caching is missing, use only explicit markers on content blocks. For a multi-turn conversation, that means marking the last content block of the most recently appended turn:

```json
"messages": [
  {"role": "user", "content": [
    {"type": "text", "text": "<newest turn>", "cache_control": {"type": "ephemeral"}}
  ]}
]
```

A wrapper can add the top-level field where it's supported and fall back to this pattern elsewhere.